**Avoiding a reviewer hold caused by unreadable code**

If a plugin submitted to the Claude plugin directory contains code that the directory's security scan is unable to read, that code is held for a reviewer. Compiled files, packed files, and minified files are the forms to stay away from for this reason. A developer whose build step minifies a script, for example, should commit the script in its readable form rather than the minified output. Committing readable source lets the security scan read the code while it looks for behavior the plugin doesn't disclose.